**Pattern rules for `sshHostAllowlist`**

`sshHostAllowlist`, the managed setting that limits hosts for Claude Desktop SSH sessions, uses case-insensitive patterns. `*` matches any host, and `*.example.com` matches `example.com` and every subdomain. Anything else is an exact match against the hostname after `~/.ssh/config` resolution. This example allows `devboxes.example.com`, its subdomains, and the exact host `bastion.example.com`:

```json
{
  "sshHostAllowlist": ["*.devboxes.example.com", "bastion.example.com"]
}
```